Halfway through a live demo rehearsal, Mei has the MCP Inspector open in her browser when she remembers a second server she built. She adds it from a terminal, then reaches to shut down and relaunch the browser tool, a habit she keeps for any change made outside it.

The relaunch is unnecessary. When the MCP Inspector CLI changes the catalog (the saved list of named servers) with `servers/add`, `servers/edit`, or `servers/remove`, a web client that is already running picks up the change. These methods use the same code as the web client's own server list.

```bash
mcp-inspector --cli node build/index.js --method servers/add --server my-server
```

The write goes to the writable catalog, meaning the one set by `--catalog`, `MCP_CATALOG_PATH`, or the default. Passing `--config` to these methods is refused.